**Product wants users to follow along during a multi-step tool run, but not read Claude's reasoning. Surely it's all or nothing?**

There is a middle option on the Claude API: progress updates. A progress update is a short note that Claude writes between tool calls, saying what it found and what comes next. Display these notes as a status line during tool use, and the reasoning itself stays hidden.

Picture an agent that searches several files before proposing a fix. Between calls, the status line tells the user what the last step turned up and where Claude is heading. You don't need to show thinking summaries to offer that view.